**Q: My understanding is that FutureHouse tested a range of models on its own benchmark before settling on Claude. Is that right?**

Yes. FutureHouse, a nonprofit that builds AI agents for scientific research, evaluated numerous AI models with its LAB-Bench benchmark and then selected Claude. It cited three capabilities that scientific applications demand. The first was recognizing uncertainty, which Anthropic's case study on FutureHouse calls a fundamental requirement in science. The second was contextual understanding, meaning handling complex literature while keeping track of metadata like citation counts and journal quality; FutureHouse's Skarlinski named Claude 3.7 on that point. The third was transparent reasoning, so that researchers on FutureHouse's platform can see why citations were chosen and how conclusions were reached.